CMEK with AWS KMS is the way to use customer-managed encryption keys (CMEK) for Claude when the key lives in AWS Key Management Service. The setup has three parts: create an AWS KMS key, give Anthropic access to it through the key policy, and put the key to use in Claude Platform or Claude Enterprise. One group of organizations takes a different route. If the Claude Console sidebar shows **Account managed by AWS**, the separate CMEK setup for Claude Platform on AWS applies instead.